Three controls separate the two ways of letting one Claude model advise another mid-generation: `max_uses`, `max_tokens` and caching options. An agent in Claude Managed Agents gets none of them, since its `advisor` setting in the `multiagent` block does not accept them. A project that depends on any one of the three should therefore be built on the Messages API, where all are available on the tool of type `advisor_20260301`. The advisor is in beta on both APIs.